A user who describes a form in words, for instance by saying "make me a form" or "build a survey", is making the kind of request that the Paperform plugin for Claude routes to its build-a-form skill. The steps run in order: a new Paperform form is built from the description, it is refined, it is published once the user confirms, and its live link is shared.